**Q: We want per-model spend for whole agent runs in the Python Agent SDK. Is `model_usage` complete enough to treat as the bill?**

It is broad, but it is an estimate, not authoritative billing. On `ResultMessage`, the final message of a run, `model_usage` is a dict mapping model names to per-model usage. It covers every model call made through the query pipeline: the main loop, subagents, and internal calls such as compaction and Workflow agents. Some helper calls outside that pipeline, such as token-counting requests, are excluded.

Use it in preference to the `usage` dict, which counts only the main loop, when you want tokens and estimated cost across the run.

```python
def report(message):  # message is a ResultMessage
    for model, stats in (message.model_usage or {}).items():
        print(model, stats["inputTokens"], stats["outputTokens"], stats["costUSD"])
```